**`CLAUDE_CODE_PROVIDER_MANAGED_BY_HOST` and managed model selection**

`CLAUDE_CODE_PROVIDER_MANAGED_BY_HOST`, set by a host platform that embeds Claude Code and manages its provider routing, changes how managed settings affect model choice. Claude Code ignores model-selection keys such as `model`, `fallbackModel`, and `modelOverrides` there, whichever managed source delivers them. It also ignores variables such as `ANTHROPIC_MODEL` and the `ANTHROPIC_DEFAULT_*_MODEL` family in a managed `env` block. The host's model configuration therefore beats an out-of-date managed model pin. One exception remains: an `availableModels` allowlist in managed settings still applies, unless the host supplies its own.